**Q: I've had assistants quietly guess at meeting times before. How is Claude told to present times in Anthropic's Small Business plugin, especially if my calendar data is inconsistent?**

The plugin's chain-seams guide gives two instructions. Whenever something is outward-facing or a meeting has attendees, Claude is to convert the time into the owner's zone and print the zone, as in "9:00am PT." When the time-zone signals disagree, Claude is to name the contradiction instead of picking silently. The guide's sample wording is: "Your calendar stores these as Eastern but is labelled Pacific — I've read them as 8:00am Portland time. Worth a look." Its reasoning is that a named contradiction takes ten seconds to check, while a silent guess costs a meeting.